Checking a legal review from Claude follows a set order and comes before using or sharing it. First, find each quoted clause in the draft and confirm its wording and section number. Second, wherever the review says "no clause found," search the draft yourself. Third, compare the findings with your own redline from that negotiation. If something is wrong, say so in the same chat and ask Claude to correct the review.